**Since I have to reinstall the sandbox chart anyway to get onto `v1beta1`, can I tidy up my egress settings in the same pass?**

Leave them alone for this operation. Reinstalling the self-hosted Claude Managed Agents sandbox chart, the recovery used when GKE removed the Agent Sandbox `v1alpha1` API before an environment was switched, doesn't remove old policies. For that reason, other `egress` and `gke` values must stay as they are.

Before reinstalling, do two things in the environment's sandbox values file (`cma-values.yaml`). Delete `gke.sandboxAPIVersion` if you had set it; it is the one `gke` value that should change. Then confirm that `image.tag` or `image.references`, if either is present, matches the release your server runs.